**How the Kotlin MCP weather server reaches the National Weather Service**

Requests from the Kotlin weather server in the Model Context Protocol (MCP) tutorial share a set of defaults. The URL is `url("https://api.weather.gov")`, the headers are `Accept: application/geo+json` and `User-Agent: WeatherApiClient/1.0`, and the content type is `contentType(ContentType.Application.Json)`. JSON handling comes from the `ContentNegotiation` plugin, installed as follows:

```kotlin
install(ContentNegotiation) {
    json(Json { ignoreUnknownKeys = true })
}
```

The URL, headers and content type sit in a `defaultRequest` block, and the whole configuration belongs to a Ktor `HttpClient(CIO)`.